An identifier such as `vcrd_011CZkZEMt8gZan2iYPQfSkw` next to one such as `vlt_011CZkZDLs7fYzm1hXNPeRjv` appears in a sample Claude API response about a vault credential. The `vcrd_` value sits in `id` and names the credential, while the `vlt_` value sits in `vault_id` and names the vault that holds it. The JSON object labels itself with `"type": "vault_credential"`. It is what `POST /v1/vaults/{vault_id}/credentials/{credential_id}`, the beta Update a Credential endpoint enabled by `anthropic-beta: managed-agents-2026-04-01`, sends back.